**Same token, same request, so a retried resume is idempotent and replays the cached answer for free, correct?**

That's a mistaken assumption. In the Resumable Messages beta on the Claude API, each retry of a resuming request that the API serves has three effects: it is billed, it generates new output, and it can run server tools again.

Because the retry writes fresh output, whatever new text a failed stream had already put on screen doesn't carry over. Remove the failed stream's new output from your display, and show what the retry produces. Resending with the same token remains the right response to a 429, a 5xx error, a stream `error` event or a missing response, provided you account for the billing and the possible tool reruns.